Where does the login go? The developer of a food-truck ordering assistant has an agent that knows the address of the menu tool server, and has considered pasting the server's token into the first chat message. Claude Managed Agents (beta) has a dedicated place for it. Credentials for an MCP server are kept in a vault, and the vault is attached when a session (one run of the agent) is created. `POST /v1/sessions` takes a `vault_ids` array:

```bash
curl -X POST https://api.anthropic.com/v1/sessions \
  -H "Content-Type: application/json" \
  -H "x-api-key: $ANTHROPIC_API_KEY" \
  -H "anthropic-version: 2026-10-21" \
  -H "anthropic-beta: managed-agents-2026-04-01" \
  -d '{
    "agent": "agent_abc123",
    "environment_id": "env_abc123",
    "async_tools": { "type": "enabled" },
    "vault_ids": ["vlt_abc123"]
  }'
```

Vault `vlt_abc123` contains credentials for the URL of the MCP server that `agent_abc123` declared in its `mcp_servers` array. The agent's own definition holds no authentication.